**A one-line message factory that needs an `if`**

This helper still runs on the Anthropic Python SDK v2, yet it no longer passes type checking:

```python
def to_message(role: Literal["user", "assistant"], text: str) -> MessageParam:
    return {"role": role, "content": text}
```

Each type in the union is for a single role, and a dict whose role could be either one fits none of them. Test `role == "user"` and return `{"role": "user", "content": text}`, then return `{"role": "assistant", "content": text}` otherwise. Each branch then satisfies `MessageParam`.